# The audit scope on an Enterprise Admin API key

An Enterprise Admin API key holds scopes, which are named permissions that decide what the key may call. Some scopes belong to a single API, but `read:org_audit` crosses several. It is a read-only scope intended for security audits.

A key that holds `read:org_audit` can call five sets of endpoints:

* All read endpoints of Admin API user management
* All read endpoints of the Compliance API
* All `GET` endpoints of the Plugins API
* All `GET` endpoints of the Connectors API (in beta)
* The read endpoint for the IP allowlist (in beta)

The Compliance API entry makes the scope broad. In an organization where the Compliance API is enabled, the key reads members' chats, files, projects, artifacts, and session transcripts. The scope therefore exposes member content as well as configuration.

The list of five is also the boundary. The other APIs that Enterprise Admin API key scopes unlock are outside `read:org_audit`. The Spend Limits API and the analytics APIs are two examples, and they have their own read scopes, `read:spend_limits` and `read:analytics`.

Creation of such a key is restricted to one person: the primary owner. An organization owner can select only Compliance API scopes, so an organization owner who wants an audit key has to ask the primary owner. A newly created key with `read:org_audit` reaches just the organization in which it was created.